An advisor preparing for an afternoon review asks to see the page behind a statement cited to CAIS, but the image can't be delivered. He still needs a way to check it.

The CAIS rules in the Claude for Financial Advisors plugin cover three failures: the `render_citation_page` result was cut short, CAIS returned an error, or Claude has no way to show the page or save it from the result itself. Claude is told to say in one sentence which of these happened. It then gives the citation as the document carries it, along with the session link, `https://members.caisgroup.com/caisey/<session ID>`, where CAIS shows the thread with its citations. Claude is also told to leave no file beside the document that it could not open as the page.